An onboarding engineer at a logistics software firm is drawing up a checklist for new customer profiles. Her draft has a step to create a settings record for each profile's keys and buckets, and a matching step to delete it during cleanup.

Neither step is possible in the Claude API, and the first isn't needed. Every user profile already has one `BetaGoogleManagedDataControls` object, whose `type` is always `"google_managed_data_controls"`. It holds the profile's encryption key and storage bucket settings for Claude on Google Cloud's Agent Platform. The object can be read and updated, but it can't be created or deleted.

She rewrites the checklist around reading and updating the existing object. The read is `GET /v1/user_profiles/{user_profile_id}/providers/google/data_controls`, a beta endpoint that requires `google-managed-data-controls-2026-09-01` in the `anthropic-beta` header.